To see the versions of a Managed Agents agent from Rust, a program requests `GET /v1/agents/{agent_id}/versions`, and the answer is typed as `Page<BetaManagedAgentsAgent>`. Listing is the only operation that the Anthropic Rust SDK exposes on this beta versions resource, which has no create, retrieve or delete method. The call is `list`, taking `VersionListParams`, on `client.beta().agents().versions()`.

```rust
// version_params is a VersionListParams
// awaiting yields Page<BetaManagedAgentsAgent>
client.beta().agents().versions().list(version_params).await
```